**Why a gateway sees nearly the same traffic as Anthropic's API**

An operator inspecting traffic from Claude Code at an LLM gateway will find almost the same `anthropic-beta` values and body fields that Anthropic's own host, `api.anthropic.com`, gets. The only omissions are a few diagnostics and defaults kept for direct connections, and because that group varies by release, it is unsafe to depend on what is in it. This near-identical traffic comes from how Claude Code handles a gateway configured through the `ANTHROPIC_BASE_URL` variable: it assumes the gateway speaks the Anthropic format.